A product manager at an architectural-scanning company wants three things while a long point-cloud job runs on an MCP server: a distinct event to watch for, an idle session, and an agent that can say "60% done."

The job is an MCP Task, a long-running MCP call in Claude Managed Agents (beta, header `managed-agents-2026-04-01`) that requires async tools. None of the three wishes matches how it works.

An MCP Task produces the same events as any other MCP tool call, so the existing handler suffices, and `agent.mcp_tool_result` arrives when the call ends. The thread doesn't go idle. It stays `running` for the task's duration, so runtime accrues and belongs in the cost estimate. Progress is invisible to the agent, even when the MCP server reports it, so the agent can't be the one to announce a percentage.